**Q: What role does Anthropic play for data when Claude is consumed via Microsoft Foundry, and is there anything to read before the first request?**

Anthropic acts as an independent processor for Microsoft. As a customer using Claude through Microsoft Foundry, you are subject to Anthropic's data use terms, published at https://www.anthropic.com/legal, and Anthropic provides its safety and data commitments.

On reading ahead: customers who have data retention or HIPAA requirements should review the guidance titled "Data handling on Claude in Microsoft Foundry" before they send any data. The order matters, because that review is meant to happen before data goes to a Claude deployment rather than afterward.